`"agent": "agent_abc123"` is the short way to reference an agent in a Claude Managed Agents session create request (`POST /v1/sessions`, beta `managed-agents-2026-04-01`): a bare ID string. The same field also accepts an object that carries `type`, `id` and `version`. Either way, the ID belongs to an agent that was created beforehand.

```json
"agent": "agent_abc123"
```

```json
"agent": { "type": "agent", "id": "agent_abc123", "version": 1 }
```